**Q: Our agent harness is old and messy, and a single request seems to rewrite history in several places. Should we plan preserved-thinking fixes per break pattern?**

Plan them per attribution line. An attribution line describes one edit to previously sent content, and that edit traces to one site in your code. On Claude API models with preserved thinking, such as Claude Fable 5.1, those edits invalidate later `thinking` blocks.

Several edits landing on the same request is the normal situation in a harness that has grown over time. A break pattern is then the wrong unit of work. Get the lines by running the `prefix_diff.py` script on the pair of requests where each conversation first breaks, rank those lines, and give each one its own code diff.